An export from a Claude Enterprise organization isn't limited to conversation content. Alongside chats and session transcripts, a team can obtain files, projects, users, and activity, which makes six categories in total. All six are retrieved for audit and export purposes, after the events have occurred, through calls that the organization makes to Anthropic. The feature that provides them is the Compliance API.